**Cloud commands lose their logins**

After her company tightened its settings, a DevOps engineer finds that commands in Claude Desktop Code sessions can't use her saved AWS login.

In Claude Desktop 18.57950.2 and later, sandboxed commands can't read saved SSH and cloud logins such as `~/.aws`, `~/.config/gcloud`, and `~/.ssh` (apart from `known_hosts`, `allowed_signers`, and public keys) in two cases:

* **Claude Code's own settings turn on the sandbox.** These can be the user's settings, a repository's, or Claude Code managed settings.
* **Claude Code managed settings tighten the sandbox.** They set `sandbox.failIfUnavailable`, `sandbox.network.allowManagedDomainsOnly`, or `sandbox.filesystem.allowManagedReadPathsOnly` to `true`, or `sandbox.allowUnsandboxedCommands` to `false`.

Her company set `sandbox.allowUnsandboxedCommands` to `false`, so the second case applies. An administrator can restore access in the Claude Code managed settings where the session runs.